**Keeping Go requests small in a long Claude conversation**

To send only the newest messages on each turn from Go, use the helper for message threads, a beta Messages API feature that holds the conversation on the server briefly. The helper ships in `github.com/anthropics/anthropic-sdk-go/v2` starting with v2.2.0. Two parameter types divide the work: creation uses `anthropic.BetaMessageThreadCreateParams`, and every turn uses `anthropic.BetaMessageThreadSendParams`. The first goes to `NewThread`, the second to `Send`.

```go
// Once, to create the helper
client.Beta.Messages.NewThread(anthropic.BetaMessageThreadCreateParams{...})

// For each turn
thread.Send(ctx, anthropic.BetaMessageThreadSendParams{...})
```